**Q: Same provider in the device profile and in our bootstrap response. So Claude Desktop can't consider those "different connections", can it?**

It can. The provider is only one point of comparison between the device's own inference connection and the one that the bootstrap server sends. A different address, region, project, or workspace also makes them differ, and those are examples, not a full list. A rotated key or a per-user key can count as a different connection as well, and so can an invalid value in your server's connection.

The difference matters on Claude Desktop 20.24353.0 or later, which then waits at launch for a valid connection from the server. After you correct an invalid value, have users restart Claude Desktop.